The directory `skills/triage/references/` in Anthropic's On-Call Kit (anthropics/oncall-kit) holds one reference file per failure class, used by the triage skill, a markdown instruction file that tells Claude how to triage an alert. These files are meant to be replaced by whichever team adopts the kit. The README illustrates this with a payments on-call, which would keep `card-declines.md` and `webhook-lag.md` there instead of the CI files `test-failures.md` and `merge-queue.md`.